**Lookup table: six source identities in an EFS bucket's transcripts and review roles**

A source identity is the label on an assumed-role session. Anthropic uses it to name each session's job, and CloudTrail records it. In the CloudFormation template for an Enterprise Frontier Safeguards (EFS) customer-held Amazon S3 bucket on Claude Platform, the transcripts role and the review role each accept exactly three identities.

Either role can be assumed only by an Anthropic role that sits in AWS account `804820989669`, belongs to Anthropic's AWS organization and has no path. The name pattern differs: `anthropic-storage-broker-*` for `anthropic-efs-${RoleDigest}-transcripts`, and `anthropic-review-broker-*` for `anthropic-efs-${RoleDigest}-review`.

| Source identity | Role | S3 access |
|---|---|---|
| `anthropic-efs-transcripts` | transcripts | Writes under `transcripts/*` |
| `anthropic-efs-transcripts-removal` | transcripts | `s3:ListBucketVersions` and `s3:DeleteObjectVersion` under `transcripts/*` |
| `anthropic-efs-transcripts-check` | transcripts | Writes, lists versions and deletes, only under `transcripts/test-setup/*` |
| `anthropic-efs-review-cases` | review | Every grant of the role except the removal grants |
| `anthropic-efs-review-responses` | review | The same grants as `anthropic-efs-review-cases` |
| `anthropic-efs-review-removal` | review | Lists and permanently deletes versions under `review-cases/*`, `review-summaries/*` and `review-notices/*`, with no other S3 action |

The two removal identities have a narrower gate, a deny statement called `OnlyNamedRolesMayRemove`. For transcripts, `anthropic-storage-broker-transcripts` is the single Anthropic role that can start a removal session. For review files there are two, `anthropic-review-broker-cases` and `anthropic-review-broker-aws`, and within the review role no other identity can delete anything.

The check identity belongs to the setup check. Each probe object that it writes must use SSE-KMS with the stack's key and include `If-None-Match`.